**We serve Claude through Amazon Bedrock and also the Claude API. Same "is ZDR live yet" check for both?**

The check differs. On Amazon Bedrock, your Anthropic account team confirms that zero data retention (ZDR) access is on. That also holds for Claude Models on Google Cloud (Google managed) and Microsoft Foundry.

On the other platforms, which are the Claude API, Claude Platform on AWS, and Claude Models on Google Cloud (Anthropic managed), you verify it yourself. Confirm the retention settings of your workspaces, then send a test request through the workspace for eligible end customers to a model that your terms cover.

Whichever check applies, complete it before you move eligible end customers' traffic.